Viktor maintains a data-cleaning skill that colleagues open in Claude every day, yet his report of downloads shows only a handful. He assumes the report is dropping events.

The low count follows from what the Claude Compliance API records. The `claude_skill_downloaded` activity (a `ClaudeSkillDownloaded` object in `GET /v1/compliance/activities`) appears when a member explicitly downloads a skill's files to their device. Three actions count: the Download action in Claude, saving a single file from the skill viewer, and an install that the member asked one of their Claude apps for.

Three other things are not recorded: background syncs to the Claude apps, viewing a skill in the app, and services reading a skill on the member's behalf. Viktor's number therefore measures deliberate downloads, and colleagues who only view the skill never show up in it.